An organization that wants its internal systems to show which members took which of Anthropic's courses on using Claude, and who finished them, needs one record per member per course. That record is called an enrollment, and the courses belong to Claude Academy (academy.claude.com). For Claude Enterprise organizations, the way to get those records programmatically is the Admin API, which lists the organization's Claude Academy enrollments.